An agent that finishes its task and then begins reviewing and verifying again unprompted, perhaps launching subagents the harness offers and fixing related problems it spotted, spends additional time and tokens. Claude Sonnet 5.5 rarely does this when effort is `high` or lower, which makes that range the right one for routine jobs. The levels where the model can behave this way are `xhigh` and `max`.